# Pre-Launch Checklist: Prompt Caching for a Multi-Agent Service on the Claude API

Four checks catch wasted cache writes before release. A *breakpoint* is a block carrying `cache_control`, and a *pre-warm* is a `max_tokens: 0` request that writes the cache ahead of real traffic.

**Long turns have stepping stones.** A breakpoint finds a prior entry only within 20 positions behind it, and a miss beyond that range is silent. Confirm that long turns get an intermediate breakpoint about every 15 positions, or that the marker sits within 20 positions of the previous turn's last cached block.

**Workers share exact bytes.** When N parallel workers each build a slightly different prompt over the same context, the result is N separate cache entries, and no worker reads another's. If input cost dominates, consider fewer lanes over a byte-identical shared prefix, or a single worker that makes N passes in sequence. Both layouts convert writes into reads.

**The pre-warm has a reason to exist.** With continuous traffic, meaning requests that arrive no more than the cache TTL (time to live) apart, the first real request warms the cache and later requests hit it. A separate warm call is then purely an extra write and should be removed.

**A retained pre-warm marks the right block.** Its `cache_control` belongs on the last block that the real request also contains, which is the system prompt or the tool definitions. It must not sit on the placeholder user message, and top-level automatic caching must not be used, because that would key the cache to the placeholder. The placeholder itself may be any non-whitespace string. The API reads it during prefill and never answers it.